A QA lead has been burned by tools that bury teams in wrong warnings, so she asks how often an AI reviewer finds anything, and how often it is mistaken. Anthropic published figures from months of running Code Review, the Claude Code feature, on its own pull requests (PRs). Among large PRs, meaning over 1,000 lines changed, 84% got findings, averaging 7.5 issues. Among small PRs under 50 lines, 31% got findings, averaging 0.5 issues. Anthropic's engineers largely agreed with what it surfaced, marking less than 1% of findings as incorrect. These are Anthropic's internal results, and they show findings concentrating on big changes, with small ones more often passing without any.